# Troubleshooting: Claude Code transcripts remain on a former developer's computer

**Applies to:** Claude Code (local mode), which covers terminal sessions and the Code tab of Claude Desktop, in a Claude Enterprise organization with the HIPAA configuration applied.

**Symptom:** A developer has left. Their account was removed from the Claude organization, and they typed `/logout` in Claude Code on their last day. An administrator opens the returned laptop and still finds transcripts in `~/.claude/projects/` (on Windows, `~` means `%USERPROFILE%`).

**Cause:** This is expected behavior. Whether an administrator removes the person's account or only their seat, no file on the person's machine is deleted, so locally stored sessions outlast the offboarding. The `/logout` command doesn't erase session data either.

**Why waiting doesn't fix it:** Two automatic cleanups exist, and an unused laptop triggers neither.

* Claude Code's retention sweep, which deletes certain stored data after the period set in `cleanupPeriodDays`, runs only when someone starts Claude Code. A computer where nobody launches it keeps its data.
* With the HIPAA configuration applied, Claude Desktop can delete local Code tab sessions inactive for longer than `cleanupPeriodDays`, starred ones included. It does so only while it's running, online, and signed in to the organization as the developer who owns those sessions.

Transcripts aren't the only leftovers. The Claude Desktop data folder (`~/Library/Application Support/Claude` on macOS) holds Code tab data too, and Claude Desktop can leave a deleted session's worktree behind, usually in `<project-root>/.claude/worktrees/`.

**Resolution:** To get rid of all local session data, the administrator can wipe the laptop using the organization's device management tool, since account removal and `/logout` left the data untouched. A wipe addresses the computer's copy. Cloud sessions are stored on Anthropic's servers, and Remote Control transcripts are stored there as well as on the computer.